Ravi invests for a family office and wants to see a retailer's valuation beside its rivals. He has four names in mind and wonders how they will be laid out.

The tear-sheet skill in the S&P Global plugin (GitHub repository anthropics/financial-services) sets rules for peer context in the Valuation Snapshot, the table of multiples on its Equity Research Tear Sheet. Comps are comparable companies, and the layout depends on where peer data comes from:

- If the user provided comps, the table adds a column for each one, or a "Peer Median" column if there are 3+ comps.
- If the user gave no comps but the tools return peer data, it includes a Peer Median column.
- If neither applies, it shows the company's multiples only.

Ravi's four names meet the 3+ condition for a Peer Median column. With two names, each rival would get its own column.